On Claude Platform, Enterprise Frontier Safeguards (EFS) is a per-workspace setting. An organization enables this beta Zero Data Retention (ZDR) offering one workspace at a time, and the remaining workspaces, including any on **Legacy ZDR**, stay as they were. Inside an enabled workspace there are no exceptions by model: every request to every model falls under EFS, even requests to models that don't require data retention.